**A public repository that claude.ai won't sync**

A plugin marketplace kept in a public repository on github.com or gitlab.com does not qualify for distribution through claude.ai's Organization settings. That path, offered on Team and Enterprise plans, demands private or internal visibility on those two hosts, and it supports only certain plugin source types. Check both the repository's visibility and each entry's source type before relying on it. These limits belong to organization sync, which is stricter than the Claude Code command `/plugin marketplace add`.